A product manager at a customer support tool complains that each new agent session sits silent for a noticeable stretch before doing anything. The engineer investigating also wants to confirm that incoming data cannot end up in a shell command.

In the Daytona demo from anthropics/claude-quickstarts, the delay has a known cause. `_spawn()`, the function that prepares each sandbox, runs `pip install` inside every fresh Daytona sandbox, which adds 10 to 15 seconds before `sandbox_runner.py` starts. For production, the README advises baking the SDK into a custom Daytona image and dropping that line.

On the second concern, the two commands that `_spawn()` runs in the sandbox are constants. Nothing from a webhook or a work item is interpolated into a shell command.